**Q: How does the Activity Feed relate to Security posture attestations? Is it a mirror that updates when the attestation changes?**

It isn't a mirror. The Activity Feed can hold a separate record of who made an attestation on the Security posture page in claude.ai, and that record differs from the attestation in two ways.

First, it never includes the comment, the written answer saved with the attestation.

Second, it outlasts events that change or remove the attestation. Clearing the attestation doesn't delete the record, and neither does replacing it with a new one. Deleting the attesting person's account or your whole organization leaves the record in place too.